# Planning note: the exit route from a keyed workspace

A rollout plan normally includes a rollback. For customer-managed encryption keys (CMEK) on Claude Platform, the rollback can't be "turn retention off again", because that option disappears when the key is attached. This note is for organizations on legacy zero data retention (Legacy ZDR), under which Anthropic doesn't store prompts or responses.

## What the rollout changes

The workspace chosen for CMEK moves to **Standard data retention** (30 days). The rest of the organization's workspaces are unaffected and keep Legacy ZDR. After the key is attached, the chosen workspace can't stop retaining data.

## What a rollback consists of

Returning traffic to a workspace that doesn't retain data takes two actions:

1. Create a new workspace.
2. Move the traffic from the keyed workspace to the new one.

Suppose a team attaches a key to a workspace named `reporting` and later wants that workload back on no retention. Changing a setting on `reporting` won't achieve it. The team creates another workspace and moves the workload there.

## Where the plan needs extra thought

The default workspace follows the same one-way rule, with a wider reach. If it receives a key, retention there can't be turned off, even for requests from people who didn't choose a workspace. A plan that puts the key on the default workspace should account for those requests as well as the traffic that was sent there on purpose.